A travel-booking company provisions a Claude workspace for each product team by script, and someone then opens the Console to confirm by eye that the caps were applied. The Rate Limits API can automate that audit. In the Python SDK, pass the workspace ID as the positional argument:

```python
client = anthropic.Anthropic()

rate_limits = client.organization.workspaces.rate_limits.list(
    "wrkspc_01JwQvzr7rXLA5AGx3HKfFUJ"
)

for entry in rate_limits:
    print(entry.group.type, entry.models)
    for limit in entry.limits:
        print(f"  {limit.type}: {limit.value}")
```

The loop fetches more pages automatically as needed. The result contains the workspace's overrides, the values stored on it rather than inherited from the organization, which the audit can compare with what provisioning expected. The default client reads an Admin API key from `ANTHROPIC_API_KEY`. A key scoped to a single workspace, including a workspace key, doesn't work for this call.